**Q: My MD wants a slide of past deals to help value the company. What does Anthropic's pitch-deck skill expect on it?**

A: That is a transaction comparables slide, and the content mapping reference in the Pitch Agent plugin's pitch-deck skill (anthropics/financial-services repository) lists four typical parts. The first is a transaction table showing date, target, acquirer and deal value. Valuation multiples come next, specifically EV/Revenue and EV/EBITDA, where EV is enterprise value and EBITDA is earnings before interest, taxes, depreciation and amortization. The third part is summary statistics for those multiples: mean, median, high and low. The last is an implied valuation for the subject company, which requires that company's own metrics as an input.